Material weakness, as defined by the audit-support skill in Anthropic's finance plugin, is "a deficiency, or combination of deficiencies, such that there is a reasonable possibility that a material misstatement of the financial statements will not be prevented or detected on a timely basis." The definition covers a single control deficiency as well as several acting together. The skill, which supports SOX 404 compliance work, uses the term when classifying control deficiencies.